# How to Finish a Month-End Close: T+3 to T+5 with the close-management Skill

These steps follow the checklist of the close-management skill, part of the finance plugin in Anthropic's knowledge-work-plugins repository. Days are counted from T+1, the first business day after month-end. Flux analysis means variance analysis. The skill assists with close workflows and does not give financial advice, so qualified financial professionals should review every activity below.

**On T+3, reconcile and take a first look at results.**
1. Complete all balance sheet reconciliations.
2. Post any adjusting journal entries that reconciliation identified.
3. Complete the intercompany reconciliation and elimination entries.
4. Run the preliminary trial balance and income statement.
5. Perform preliminary flux analysis on the income statement.
6. Investigate and resolve material variances.

**On T+4, reach the soft close.**
1. Post tax provision entries for income tax, sales tax and property tax.
2. Complete the equity roll-forward, covering stock compensation and treasury stock.
3. Finalize all journal entries, which is the soft close.
4. Generate the draft P&L, balance sheet and cash flow statement.
5. Perform detailed flux analysis and prepare variance explanations.
6. Hold management review of the financial statements and key metrics.

**On T+5, reach the hard close.**
1. Post any final adjustments from management review.
2. Finalize the financial statements, which is the hard close.
3. Lock the period in the ERP/GL (general ledger) system.
4. Distribute the financial reporting package to stakeholders.
5. Update forecasts and projections based on actual results.
6. Conduct a close retrospective to identify process improvements.

Flux analysis appears twice, in preliminary form on T+3 and in detailed form on T+4.